**An auction house's agent nudges its colleague**

When bidding on a lot closes, an auction house's cataloguing agent tells an invoicing agent to proceed. A home-made helper in its `limited` cloud sandbox on Claude Managed Agents (beta) posts a message to the other session through the Claude API. If nothing happens, it runs the invoicing deployment directly.

Both branches are restricted. Sending session events, running a deployment and unpausing a deployment from such a sandbox return 400 with a key from the session's organization. With another organization's key, the same calls return either 400 or 403, so no choice of key rescues the helper.

This error reaches sandboxes in stages from December 14, 2026, which means the helper may work for now. The developer should move the event and deployment calls out of the sandbox anyway.